**Miggo extension: tool count**

The Miggo extension, an MCP (Model Context Protocol) server that links Claude to a Miggo security environment, provides 25 tools according to its listing in the Claude marketplace. The listing says the tools are meant "to explore and analyze your application security posture," and it names the areas this posture includes: services, endpoints, vulnerabilities, findings, dependencies and third-party integrations.